If Claude stopped working on a task partway through, think back to whether the Claude Desktop app was closed or your computer fell asleep. Either event may have ended the work when the task was a local Claude Cowork session, which depends on the desktop app remaining open from start to finish. On Pro, Max, and Ultra plans, the term covers tasks begun on your computer before October 6, not sessions in the cloud.